File access in Claude Cowork, Anthropic's product for delegating multi-step knowledge work to Claude, lets a user select the folders that Claude Cowork can read from and write to. Once a task is done, the finished work is delivered directly back to those selected folders. Working with local files requires the Claude Desktop app, which runs on macOS, Windows, and Linux (Debian and Ubuntu, in beta). Claude Cowork itself is available on paid Claude plans.